A platform team at a manufacturer blocks out an afternoon to add safeguards to the workspace behind its maintenance-manual chatbot. Last time they attempted an infrastructure change, they lost hours discovering missing permissions one at a time, so they want a checklist first.

For Enterprise Frontier Safeguards (EFS), a beta feature, setup on Claude Platform on AWS has three prerequisites:

* **The Admin role in the Claude Console.** It comes from opening the **Claude Platform on AWS** service page in the AWS Console, selecting **Admin**, and clicking **Sign in**.
* **Access to EFS for the organization.** Access alone doesn't turn EFS on for any workspace.
* **IAM permissions** for the IAM principal doing the setup.

With all three confirmed, the team can move on to adding buckets and keys, turning EFS on for a workspace, and checking the result.